**HTTP client instrumentation inside a Claude tool**

HTTP client instrumentation, when installed, gives an outbound HTTP call made by a tool its own OpenTelemetry span. For a function run by the Claude Python SDK tool runner (`client.beta.messages.tool_runner()`), that span is nested under the tool's span, `anthropic.custom_tool_use <name>`. SDK tracing is in beta. In the function below, a real weather API call would take the place of the fixed data and appear beneath `anthropic.custom_tool_use get_weather`.

```python
import json
from anthropic import beta_tool

@beta_tool
def get_weather(city: str) -> str:
    """Get the current weather for a city."""
    # A real tool would call a weather API here.
    return json.dumps({"city": city, "temp_c": 18, "conditions": "fog"})
```